**Narrowing a session log to a single file**

A session's history mixes many kinds of events, including outcome evaluation spans and web searches, and most have nothing to do with the file you care about. Discard anything that is not a tool call, discard tool calls whose path lacks the file name, and then act on the tool's name. In Python for the Claude Managed Agents beta, this guard goes at the top of a loop over events `ev`, testing for `agent.tool_use` before you branch on `ev.name`:

```python
if ev.type != "agent.tool_use" or "brief.md" not in str(ev.input.get("file_path", "")):
    continue
```